**Test plan: verifying a switch from Claude Opus 4.6 to Claude Opus 5.6**

Claude Opus 5.6 is the current Opus model and the one to consider when leaving the legacy Claude Opus 4.6. These checks cover what differs between the two.

**Check 1: effort.** The effort parameter steers how much a model thinks. Find every Claude API call that leaves it unset. Those calls ran at `high` on Claude Opus 4.6 and will run at `medium` on Claude Opus 5.6. Compare outputs, and set effort explicitly where the old level matters.

**Check 2: thinking.** In adaptive thinking the model chooses how much to think. Claude Opus 5.6 has it always on, so retest any path written for responses produced without thinking.

**Check 3: the longest prompts.** Both models list a 1M-token context window and 128K max output on the synchronous Messages API, so the numeric limits carry over. The amount of text in a token does not. Claude Opus 4.6 came before the tokenizer introduced with Claude Opus 4.7 and fits about 750k words in 1M tokens. The current tokenizer fits roughly 555k words, or 2.5M Unicode characters. Recount the largest inputs.

**Check 4: the bill.** Input falls from $5 to $4 per million tokens and output from $25 to $20. Measure real token counts before projecting savings, because the tokenizer change affects them.

**Check 5: recent facts.** The reliable knowledge cutoff, the date through which knowledge is most extensive and reliable, moves from May 2025 on Claude Opus 4.6 (whose training data reaches August 2025) to October 2026 on Claude Opus 5.6. Refresh any expected answers that depend on later events.